**Listing resolved hostnames for SSH remote sessions**

Suppose a user enters the alias `build` in Claude Desktop, and the device's `~/.ssh/config` gives it the `HostName` `build01.corp.example.com`. Claude Desktop checks `build01.corp.example.com`, so that resolved name is the one that an administrator has to allow. The entered text is checked directly only when the SSH configuration lacks an entry for it or can't be evaluated. A session's jump hosts need a matching entry along with the destination. The list that these names are checked against is `sshHostAllowlist`, used for SSH remote sessions in Claude Desktop on third-party (3P), 1.40609.0 or later.